`valuation-reviewer` and `statement-auditor` are the two private-equity templates for Claude Managed Agents in Anthropic's `anthropics/financial-services` repository. `valuation-reviewer` ingests GP (general partner) packages, runs valuation and stages LP (limited partner) reporting, with the worker subagents package-reader, valuation-runner and publisher. `statement-auditor` audits LP statements before distribution, with statement-reader, reconciler and flagger. The steering events that direct their sessions are, in the same order:

```
Review portco valuations for fund <X> as of <date>
Tie out statement batch <id> against <fund> NAV pack
```

Only publisher and flagger have `Write` in their respective templates.